Mei teaches a programming course and prepared a minimal Linux image for the lab. Her Claude Code settings had `sandbox.enabled` set to `true`, yet during a trial she noticed shell commands running with no isolation and no startup error.

On Linux and WSL2, the Claude Code Bash sandbox needs two dependencies, `bubblewrap` and `socat`, and her image lacked them. When the sandbox can't start, Claude Code runs commands unsandboxed unless `sandbox.failIfUnavailable` is also set. Mei installs both and adds the second key:

```json
{
  "sandbox": {
    "enabled": true,
    "failIfUnavailable": true
  }
}
```

Claude Code now exits with an error at startup when the dependency check fails or the platform doesn't support the sandbox. `failIfUnavailable` defaults to `false`. One exception applies: in an Anthropic-hosted environment, Claude Code can start anyway and run commands unsandboxed.